The pushed authorization request option in Sign in with Claude (Claude Platform, beta) keeps the authorization URL's values out of the browser. In the standard Step 1, your back end redirects the user to `https://auth.claude.com/oauth/authorize` with values such as `client_id`, `scope`, `state` and `nonce` in the query string. Sending a pushed authorization request changes that step, and the cost is an additional request made by your back end.